**Q: We run two different Opus versions on Bedrock through Claude Code. I set `ANTHROPIC_DEFAULT_OPUS_MODEL`, but it only takes one value. How do I give each version its own ID?**

That variable can't do it. The family-level `ANTHROPIC_DEFAULT_*_MODEL` environment variables hold exactly one model ID per family alias, so `opus` gets a single ID. When several versions in the same family need distinct provider IDs, use Claude Code's `modelOverrides` setting. It maps individual Anthropic model IDs, such as `claude-opus-4-7` and `claude-opus-4-6`, to the provider-specific strings that Claude Code sends to your provider's API. When a user picks a mapped model in the `/model` picker, Claude Code sends your configured string instead of its built-in default.